**Q: My Claude managed agent just needs to create files and run some shell commands. Do I have to write tool definitions for all that myself?**

No. Managed agents on Claude Platform (agent loops that Anthropic runs on its own infrastructure) can use the agent toolset, which is Anthropic's bundled set of file, bash and web tools. For a task like creating a file, counting its lines and reporting back, the bundled tools are enough, and you define no custom tools.

To turn the toolset on, add it to the agent's `tools` array with the type `agent_toolset_20260401`. In the Python SDK, this is the argument you pass to `client.beta.agents.create`:

```python
tools=[
    {"type": "agent_toolset_20260401", "default_config": {"enabled": True}}
]
```